"I sort of check what's selling and reorder," a florist tells Claude when asking to have her restocking handled. She has not done the task in this conversation, so there is no transcript of it to work from.

The `build-agent` skill in Anthropic's Small Business plugin, which turns an owner's task into a new skill, has a rule for this case. Its capture guide says that an abstract description produces an abstract skill, so Claude should anchor to a specific instance:

```
Walk me through the last time you did this. What did you open first?
```

From there, Claude is told to follow the actual sequence and to ask what happened next, not what usually happens. The florist ends up recounting one real restock from start to finish instead of summarizing her habits.